Imagine trimming the output of a Claude API summarizer to shorten its wait, in a project with no eval to confirm the summaries stayed good. A low-cost way to look for damage is to take real inputs, produce the earlier and the newer answer for each, and read the pairs together. Even when the pairs look fine, the timing keeps its "quality not checked" label and suggests a direction without establishing a win. This inexpensive method is comparing old and new outputs side by side.